**I assumed the Chat tab key in Claude Desktop's managed configuration would control the Cowork tab too. Does it?**

Cowork has a key of its own. `coworkTabEnabled` is the boolean MDM key that allows the Cowork tab, and Claude Desktop v1.9659.0 (2026-05-27) added it. It actually predates the Chat tab's key, `chatTabEnabled`, which arrived in v1.13576.0 (2026-06-16).

Use `coworkTabEnabled` for plist or registry deployment. The JSON equivalent, for local-file or bootstrap remote configuration, is `enabled` inside the `coworkSurface` object, whereas the Chat tab uses `chatSurface.enabled`:

```json
{
  "coworkSurface": {
    "enabled": true
  }
}
```